**`CLAUDE_CODE_MESSAGING_SOCKET` in Claude Code**

`CLAUDE_CODE_MESSAGING_SOCKET` is the environment variable that holds the path of a Claude Code session's inbox socket, the endpoint where other sessions on the machine deliver cross-session messages. Claude Code exports it to hooks and Bash commands. If the session starts with messaging on, the variable is set before any hook runs, `SessionStart` included. The same path is visible in `/status`, in the `Peer address` row, where it carries the prefix `uds:`.